# Change request: move Claude Platform on AWS traces to a shared gateway

**Summary.** Our OpenTelemetry destination, the OTLP/HTTP endpoint that receives spans from Claude Platform on AWS, moves from `old-collector.example.com` to `gateway.example.com`.

**Approach.** We edit the existing destination. The organization is at its limit of 10 destinations, and disabling one wouldn't help, since disabled destinations are counted. The destination selects 40 workspaces, far below the maximum of 1,000.

**Steps.**

1. Change the host in the **OTLP endpoint URL**.
2. Enter the header values again, which a host change requires.
3. Set the **Traces endpoint URL** to the same new host. Clearing it is the alternative.
4. Click **Save**.

**Authentication.** The gateway will check an `authorization` request header. The gateway team proposed an IP allowlist, and we declined it: on Claude Platform on AWS, the addresses that deliveries come from can change.

**Size check.**

| Item | Ours | Limit |
| --- | --- | --- |
| Endpoint URL length | under 100 characters | 2,048 characters |
| Header count | 2 | 20 |
| Longest header name | 13 bytes | 128 bytes |
| Longest header value | about 900 bytes | 4,096 bytes |
| Names and values combined | about 950 bytes | 16,384 bytes |

**Verification.** Every delivery request carries `User-Agent: Claude-Platform`. After we send a Messages API request in a covered workspace, the gateway team filters its logs on that header to see the traffic arrive, and we filter on `service.name` = `claude-platform` in the observability platform to find the spans.